**When did the Claude API start letting you write the beginning of Claude's reply in a request that also uses tools? I remember those two not going together.**

The technique is called prefilling: you supply the opening of Claude's response yourself, and Claude continues from it. The Claude API added the ability to prefill Claude's response when using tools on January 15, 2025, so your memory likely comes from before that release. If you're reading older code that drops the prefill whenever tools are present, it may have been written ahead of that date. The same day's release also updated prompt caching to read automatically from the longest previously cached prefix.